Moving a content-block request from `client.messages()` to `client.beta().messages()` in the Claude Java SDK changes the item types but leaves the method name alone. `ContentBlockParam` items give way to `BetaContentBlockParam` items, such as `BetaContentBlockParam.ofImage(BetaImageBlockParam.builder()...build())`. Renaming the call to `addUserMessageOfBetaContentBlockParams` would be a mistake. The beta `MessageCreateParams.builder()` still calls it `.addUserMessageOfContentBlockParams(...)`.

```java
// image was built with BetaImageBlockParam.builder()
List<BetaContentBlockParam> blocks = List.of(BetaContentBlockParam.ofImage(image));

MessageCreateParams.builder()  // com.anthropic.models.beta.messages
    .addUserMessageOfContentBlockParams(blocks);
```